Sellers on a secondhand clothing marketplace upload front, back and label photos of each garment, and Claude suggests a category and title. The feature was prototyped on the Claude API with links to the hosted photos. The company has since decided to run production on Claude Models on Google Cloud (Google managed), and the developer hopes to carry the requests over unchanged.

Image input, called vision, is available on that platform through the Messages API for all models, so the model choice can stay. Two things differ. Only base64 image sources are accepted, which means each `image` content block must switch from the `url` source type to `base64`, with the photo's encoded data inside the request body. The request size limit is also lower than the Claude API's. A listing with many embedded photos may therefore need smaller images or fewer of them in each request.